**Logging output tokens once the stream ends**

*We log how many tokens each Claude reply uses. After moving to streaming in the Rust SDK for the Claude API, where do I read that number?*

Read it from the final message. Create the stream with `accumulate()`, then call `stream.final_message().await?`, which returns the complete message, usage included:

```rust
let mut stream = client.messages().create_stream(params).accumulate().await?;
while let Some(event) = stream.try_next().await? {
    if let Some(text) = event.text_delta() {
        print!("{text}");
    }
}
let message = stream.final_message().await?;
println!("\n{} output tokens", message.usage.output_tokens);
```

The count you want is `message.usage.output_tokens`. Note the placement of `accumulate()`: it goes before `.await`, and it is what makes the stream build that final message.